A narrow question involves only a small amount of reading, which leaves almost no tokens to move from an expensive model to an inexpensive one. Building a Managed Agents team for such a question gains little, since the benefit of cheap workers depends on a big reading bill. This is one of the cases where the orchestrator pattern, a frontier planner directing cheap reader models, fails to pay for itself.